"Band breaches" and "Cash drag" are the first two items under Flags in the portfolio-rebalance-review drift-analysis template of Anthropic's Claude for Financial Advisors plugin. Band breaches lists each sleeve, meaning a slice of the portfolio's allocation, that is outside its band and by how much. Cash drag gives cash as a percentage of the household against the cash sleeve of the reference, with any known reason the cash is held. Either item can read "none".